**Q: We're too small to staff a whole team for Claude Code. Is naming one owner enough to get started?**

Yes. Anthropic's May 2026 guidance on Claude Code in large codebases says the minimum viable version of ownership, for an organization with no dedicated team, is a DRI: one person who owns the Claude Code configuration. That person needs the authority to make calls in four areas: settings, permissions policy, the plugin marketplace, and conventions for CLAUDE.md, the context file Claude reads automatically each session. The DRI also carries an ongoing responsibility to keep all of these current, so the role does not end once the initial setup is done.